The design studio at a furniture maker works on Macs, while accounting and the warehouse office run Windows PCs. A desktop support technician has been asked to get Claude onto all of these machines before the company's Claude Cowork rollout, and he has been searching for one set of instructions that covers both.

The Help Center handles the two operating systems in separate articles. "Deploy Claude for Mac" is the one for the design studio's computers, and "Deploy Claude for Windows" is the one for accounting and the warehouse office. Because his company has both kinds of machine, he needs to read both.

Links to the two articles appear in the reference list on Claude Academy's "Set up and govern Cowork" page, alongside other material for teams that are rolling out Cowork.